`meta` is the place for sidecar data on a `results.jsonl` row in the `/claude-api build-eval` workflow. Its contents, such as provenance IDs or raw annotator notes, are carried through but never rendered in the report. The visible counterpart is `tags`, which holds short labels that help someone make sense of a case's score at a glance: difficulty, source, user segment or language. The deciding test for any detail about a Claude app's eval case is whether it matters for reading the result.